**Where the internal-gl connector sits in the Month-End Closer**

Exactly one connector appears across the three tiers of Anthropic's Month-End Closer managed-agent template in anthropics/financial-services. It is called internal-gl, and its access is read-only. The tier that holds it stays away from the untrusted supporting invoices and vendor statements, and it works with the tools `Read`, `Grep`, `Glob` and `Agent`. In the template's security table, this tier is listed as `rollforward` / Orchestrator.